Before involving her company's device management server, a Mac administrator at a games studio wants to try a Claude Code policy on her own laptop. A colleague at another office also uses a management tool that only accepts a complete profile.

One file in the anthropics/claude-code repository's `examples/mdm` directory serves both of them: `macos/com.anthropic.claudecode.mobileconfig`. It is a full configuration profile intended for local testing or for MDMs that take a complete profile.

The template ships with placeholder values for `PayloadUUID` and `PayloadOrganization`, and each deployer should replace them with their own. A fresh UUID comes from this command:

```bash
uuidgen
```

She puts the generated value into `PayloadUUID` and the studio's own value into `PayloadOrganization`. As a community-maintained template, the profile may be unsupported or incorrect, so she remains responsible for checking it.